The `anthropic-workspace-id` response header, which identifies the workspace a request's credential resolved to, is readable beyond the Messages API. The SDK accessors that expose it on Messages API responses, such as `with_raw_response` followed by `response.headers.get("anthropic-workspace-id")` in Python, read it from other Claude API endpoints as well. The Claude Managed Agents APIs are among them: on the response that creates a session, the header tells you the workspace that the session belongs to.